# Overheard in an architecture review: a Claude Enterprise MCP tunnel

Two engineers went over a proposal to connect a private ticketing server, which speaks the Model Context Protocol (MCP), to claude.ai with an MCP tunnel. The tunnel stack is a set of containers that would run in their network.

**Reviewer:** Your dependency list marks nothing as beta. Is that accurate?

**Author:** I missed one. The `setup` component, which creates the proxy's server certificate and the certificate authority (CA) that signs it, uses the tunnel certificate API. That API is in beta.

**Reviewer:** Can we do without it?

**Author:** We can if we bring our own certificates. In that case there are rules for the CA and for the server certificate, and ours would have to meet them.

**Reviewer:** Next, our hosts don't talk to the internet directly.

**Author:** Outbound connections are mandatory for the stack, but they don't have to be direct. It can get to Anthropic by way of an HTTP forward proxy.

**Reviewer:** Finally, acceptance. You wrote that QA opens `https://tickets.abc123.tunnel.anthropic.com/mcp` in a browser.

**Author:** That line has to go. Nobody but Claude can send requests to a tunnel domain, which rules out browsers and `curl` alike. An Owner adds the connector under **Organization settings > Connectors**, and QA tests it from Claude.

The revised proposal listed the beta API with its alternative, named the forward proxy as the egress path, and moved acceptance testing into Claude.